A philosophy postdoc researching AI alignment does most of her work by chatting with Claude in a browser. She hopes that research credits from Anthropic will pay for those conversations.

They won't. Credits awarded through Anthropic's External Researcher Access Program, which supports high-priority AI safety and alignment research, can be spent on API use only. The Claude web app is outside their scope.

To benefit from the program, she has to run her research prompts through the API. A Claude Console account gives her API access to the Claude model family, and if her application succeeds, the credits are applied to the account. Whatever she keeps doing in the Claude web app is not paid for by those credits.